**My agent process runs on one machine and the browser on another. I set `upload_roots`, so the browser machine's files are fenced off, yes?**

No. `BetaLocalFilePolicy` (Python) and `BetaNodeFilePolicy` (TypeScript), the file policies that ship with the SDK browser toolset (beta), evaluate paths on the filesystem of the process that runs the SDK. In your layout, that is the agent machine. The check says nothing about what a path refers to on the browser machine, so a browser there gets no protection from it.

The shipped policy is a fit only when the browser and the SDK process share one filesystem. For a browser that runs elsewhere, follow the toolset's setup for remote and hosted browsers in place of relying on these classes.